Which Google Cloud environments can prove their identity to the Claude API through Workload Identity Federation (WIF)? The test is whether the workload can request a Google-signed identity token for its attached service account. Environments that pass include Compute Engine (GCE), App Engine, Cloud Functions, Cloud Run, and Google Kubernetes Engine (GKE) when Workload Identity is used. In each of them the token comes from the same component, the instance metadata server, and access to it is the deciding condition.